**A long test run inside a background helper**

Kwame's integration tests take about twelve minutes. He hands them to a background subagent in Claude Code, a helper that works while the main conversation continues. A few minutes in, he notices that the test command itself has been moved to the background, and he wonders whether something broke.

Nothing did. Claude Code 2.1.318 (November 4, 2026) changed background subagents to move a shell command to the background after 3 minutes. The release gave the reason: the prompt cache shouldn't expire while the command runs.

The change applied on all providers, so Kwame sees the same 3-minute threshold whichever provider his team uses for Claude Code. It concerns shell commands run by background subagents. His twelve-minute suite passes that mark on every run, so on 2.1.318 or later he can expect it to be moved each time.